Step 6, "Summary", of the `/tabular-review` skill in Anthropic's corporate-legal plugin is a one-screen readout given after the table is written. It reports the document count, column count and rows completed. It lists the counts of `not_present`, `unclear` and `needs_review` per column, which the skill calls the verification workload. It names any columns where the normalization pass flagged more than 10% of rows and says where the output files are. It also reminds the user that every cell is a lead, not a finding, and requires verification before it informs a rep, a schedule or a memo.